**`resultType` in an MCP `GetPromptResult`**

`resultType` indicates the type of a result so that the client can determine how to parse the result object. In `GetPromptResult`, the Model Context Protocol (MCP) result of a `prompts/get` request, it is a string inherited from `Result`. Servers implementing protocol version 2026-07-28 MUST include it. Earlier protocol versions do not have the field, so a client that receives a result from such a server MUST treat the absent field as `"complete"`.

```json
"resultType": "complete"
```